**I'm porting the invite call to our own HTTP client. Apart from authentication, which headers does the sample request set?**

The example request for the Claude API's Create Invite endpoint (POST `/v1/organizations/invites`, which invites a user to an organization by email) sets two headers besides authentication:

```
Content-Type: application/json
anthropic-version: 2026-10-21
```

`Content-Type: application/json` declares that the body, such as `{"email": "user@example.com", "role": "user"}`, is JSON. The `anthropic-version` header carries the value `2026-10-21` in the example, and this endpoint defines it as an optional string. The third header in that request is the authentication one, `Authorization: Bearer $ANTHROPIC_API_KEY`. Sending all three reproduces the example's headers exactly.